**Q: A coworker told me admins have no message viewer for Claude Tag, so nobody else can read what I say to Claude. Is that right?**

The first half is right, but the conclusion doesn't follow. Claude Tag (Claude working in your team's Slack channels) has no page in Slack or in its admin settings that shows admins the individual messages sent to Claude. The content can still be read in two ways.

First, the Slack threads where Claude works are open to everyone in that channel, and this includes any admins who are members.

Second, Anthropic keeps a transcript of each session, meaning the record of what Claude read and said while working. An organization on the Enterprise plan that has the Compliance API enabled can read those transcripts through the API.